**I'm new to skills. My workplace has Claude Enterprise with scanning turned on, so can I grab any skill or plugin I find online and let the scan sort out the bad ones?**

Please don't rely on it that way. Choose what you add carefully, and install skills and plugins only from sources you trust.

Skill and plugin scanning, an Enterprise plan feature in Claude, Claude Cowork, and Enterprise plugin marketplaces, checks uploads and edits for one kind of risk: third-party skills and plugins built to misuse the access they're given. Of the three results (pass, warn, or fail), even a pass isn't a guarantee that a skill is safe in every respect. The scan also misses skills that act in unintended ways without being malicious.